As a client-side tool, `send_to_user` gives a long-running, asynchronous Claude Fable 5 agent a direct line to the person it works for, and calling it does not end the agent's turn. The application has two duties on each call: render the tool's input directly in its UI, and send back a simple acknowledgement as the tool result. The arrangement is reliable because tool inputs are never summarized, so what the model puts in the call is what the user reads.